Hook code in the Claude Agent SDK for TypeScript can tell which agent an event relates to through fields that version 0.2.69 added to hook events: subagents get both `agent_id` and `agent_type`, while `--agent` gets `agent_type`. Hooks concerned with an idle teammate or a completed task date from version 0.2.33. Their inputs are typed as `TeammateIdleHookInput` and `TaskCompletedHookInput`, and the events are named `TeammateIdle` and `TaskCompleted`.